# Worked example: an investigator with equity in the sponsor

This hypothetical case applies the conflict-of-interest and authorship guidance of the clinical-trial-protocol skill, from Anthropic's life-sciences repository. An investigator holds $80,000 of equity in the trial's sponsor and hopes to be an author on the results.

**Does the duty to disclose apply?** It does. The skill's policy follows 21 CFR Part 54 (Financial Disclosure by Clinical Investigators), under which every investigator and sub-investigator discloses financial interests.

**Is this interest disclosable?** The skill lists four kinds: compensation where any payment is tied to study outcome; a proprietary interest in the product (patent, trademark, copyright, licensing); equity in the sponsor exceeding $50,000; and significant payments of other sorts exceeding $25,000 annually for services not directly related to the study. At $80,000, the holding passes the equity threshold.

**Where does the form go?** The investigator fills it in each year and again at study completion and sends it to the sponsor. The sponsor maintains the records and submits them to the FDA with the marketing application.

**What happens next?** The sponsor reviews the disclosure. If it identifies a potential conflict, it assesses whether data integrity could be affected. It could increase monitoring, arrange independent data verification, exclude the investigator from the study, or disclose the conflict to the Institutional Review Board (IRB) and in publications. The IRB may review and approve, or require additional mitigation.

**What decides authorship?** The four International Committee of Medical Journal Editors (ICMJE) criteria apply: substantial contributions to conception/design or data acquisition/analysis/interpretation, drafting or critically revising the manuscript for intellectual content, final approval of the version to be published, and agreement to be accountable for all aspects. Sponsor representatives may be co-authors on the same criteria. The steering committee or principal investigator (PI) resolves disputes.